**I assumed building forms by chatting with Claude through Ninout would only handle basic stuff like a contact form. Our questionnaires have conditional paths and validation, so it's no use to us, is it?**

That assumption doesn't match what the Ninout connector's marketplace listing claims. According to the listing, Claude can build forms through conversation "From a simple contact form to complex questionnaires with conditional branching and validation." The contact form is the simple end of that range, and questionnaires like yours are named as the complex end. The listing adds that once responses come in, Claude can analyze them right in the chat. To try it, you need an account for Ask One, CREATIVE SURVEY, or Fan Fan Fan and a contract for the Ninout MCP option.